**Contacting support about Plugins API content scans: three repeat cases**

Support, rather than another upload, is the next step in Claude Platform's Plugins API when a plugin's content scan repeats its result in one of these ways:

- A new scan of the same files ends `errored` with the same `reason`.
- A new version stored after `completed` with `unknown` also reads `unknown`, and the files have nothing to change.
- A version uploaded during the setup of a release pipeline gets the same result as before, and the files have nothing more to change.